**Sign in to Cloud gateway** is an entry in the Claude Code VS Code extension's command menu, which appears when you type `/` in the prompt box at the bottom of the chat panel. It is the way to the sign-in screen for your organization's Claude apps gateway when the panel is displaying a conversation. If the menu doesn't list this entry, select **Switch account** instead. Gateway sign-in from the chat panel needs Claude Code v2.1.316 or later and a gateway URL already set on your computer.